Reverting an automatically raised per-user spend limit has two possible outcomes. Either the member gets back their earlier per-user amount, or the limit is removed and an inherited limit applies again. The Anthropic Terraform provider reports which one will happen in `reverts_to`. To trace the raise to its origin, look for the `slir_...` tagged ID of the automatically approved increase request in `spend_limit_increase_request_id`. Both sit in the `auto_raise` block of `anthropic_beta_spend_limit`.